Did the assistant misquote the price, or did the data feed return a bad one? The developer of a Claude-powered portfolio widget for smart displays cannot tell, because the test logs record each lookup request and drop whatever came back.

In the trace format read by the claude-api skill's eval report, a tool's output is its own turn. A trace is the JSON list of conversation turns saved per case as `traces/<id>_rep<k>.json`. After the `tool_call` turn, the runner script writes a `tool_result` turn with the result stored as a string in `content`:

```json
{"role": "tool_result", "content": "{\"price\": 187.42}"}
```

The JSON that the tool returned is serialized into that string, so its inner quotes are escaped. With this turn saved, the developer can compare 187.42 against the `assistant` turn that follows, such as "AAPL is trading at $187.42."